**Seeing and changing when Claude Code compacts a long session**

During a long refactor on a 1M model, Tomás notices that Claude Code compacts his conversation at a different point than it used to. His scripted runs behave the same way, and he wants to know which size applies.

The feature involved is auto-compact, Claude Code's automatic compaction of a conversation. Claude Code 2.1.334 (December 1, 2026) changed its per-model auto setting to near 400K on most current 1M models, including `-p` and SDK runs. At release the change was still rolling out, but it was already on with third-party providers or with telemetry off.

Tomás has two places to look. The `/autocompact` command sets the size. The same release added an Auto-compact window row to `/config`, where he can see and change the size that `/autocompact` sets.